**`Claude-3p` folders under `LocalCache` block package removal**

Two folders stop the removal of the standard Claude Desktop on third-party (3P) package on a Windows device:

* `C:\Users\<user>\AppData\Local\Packages\Claude_pzs8sxrjxfjjc\LocalCache\Local\Claude-3p`
* `C:\Users\<user>\AppData\Local\Packages\Claude_pzs8sxrjxfjjc\LocalCache\Roaming\Claude-3p`

On each device, the administrator searches for them in every profile, including those of users who aren't signed in, from the system account or an elevated session. If even one user has either folder, the package stays installed and the administrator contacts their Anthropic representative, because `Claude_pzs8sxrjxfjjc` can hold the app's conversations and settings.